# Worked example: following one MCP server through the Security IG's scope

Consider a Model Context Protocol (MCP) client that launches a server from a locally installed package, approves it and later calls its tools. Each stage raises a question that the MCP Security Interest Group (Security IG) lists as in scope. These are subjects the group works on, not protocol features described here.

**Installing.** The package name is one letter away from a well-known one. Typosquatting like this, along with unpinned dependencies and unsigned artifacts, falls under supply chain and provenance: the integrity of locally executed server binaries and packages, and how a client can verify what it spawns.

**Admitting.** Before dispatching anything, the client wants to know that the server is what it claims to be. The Security IG calls this server identity, attestation and admission. The requirements take in signed assertions, trust roots and the line between verification at the protocol level and verification at the registry level.

**Changing.** After approval, one tool's schema is different. This is runtime drift, or post-admission change, which covers shifts in tools, schemas or behavior once a server has been approved. The group examines whether such a change should be treated as versioning, as grounds for re-approval or as a security event.

**Reviewing.** Someone investigating an incident asks what a particular tool call did and who authorized it. Auditability and observability is the matching topic: requirements for tamper-evident records of a tool call's actions and the authority behind them, for use in compliance and incident review.